**Fixing an advisor model that won't activate in Claude Code**

An advisor model in Claude Code must be at least as capable as the session's main model, or it isn't attached to the main model's requests. Two changes resolve the mismatch: pick an advisor that ranks higher, or switch the session to a main model that ranks lower. A third option is to change nothing. If the advisor stays set, subagents whose model it can advise continue to use it, although they may use more tokens.